**`COLUMNS` and `LINES` for status line commands**

`COLUMNS` and `LINES` are environment variables that Claude Code began passing to status line commands in version 2.1.153, released May 28, 2026. A status line command is the script whose output fills Claude Code's status line. The release provided the two variables so that such scripts could size their output to the width of the terminal.